The test came back ambiguous to the developer of a trivia-question generator: with the improved prompt, a lower effort setting on the same Claude model passed the eval but cost about as much as the current setup. Now he wonders whether to try four more combinations.

In an eval-driven cost-reduction search, this test is the re-probe that follows prompt tuning, and its rule has only two outcomes. If the cheaper cell (a model-and-effort pair one effort notch or one tier down) passes at a cost under the incumbent's, it becomes the configuration that the final confirm tests. In any other case, the incumbent stands.

His cell passed but did not come in under the incumbent's cost, so the current setup stays. The re-probe covers one cell and does not reopen the model × effort search. His next run is the final confirm, at n>=3, on the incumbent.